The fingerprint of a new CA (certificate authority) that a team later backed away from can still belong in a Claude Enterprise MCP tunnel leak check. The engineer adds it to the list of expected CAs when the tunnel went back to the old CA and a proxy might still serve a certificate from the new one. A proxy on an added host counts for this condition.